A team that calls Claude through both the Messages API and Managed Agents can get SDK-side refusal retries for only part of its traffic. Messages API calls made with the SDK's beta methods qualify, provided the model is one of those supported in the beta. Managed Agents isn't covered, so a refused turn there has to be handled another way. The feature with this scope is client-side fallback, which runs as middleware on the SDK client.